**I've seen the record, search and email tools in the Day AI Connector for Claude. Is there anything for actions or the assistant, and what other odds and ends are included?**

The Connector for Day AI, an AI-Native CRM listed in the Claude marketplace, has three tools concerned with actions and the assistant: `create_action`, `get_assistant_actions` and `update_assistant`. Three more tools fall outside the main groups: `open_sidebar`, `get_share_url` and `dismiss_objects`. The marketplace listing gives these six by name, as part of the same tool list that holds `create_or_update_opportunity`, `keyword_search` and `send_email`.